An admin's Always allow setting on a limited tool in Claude's Microsoft 365 connector ends the limit for that tool right away on Team and Enterprise plans, if saved on or after November 9, 2026. The limit is what blocks users from choosing Always allow on 11 Outlook, Calendar and Teams tools. With more than one Microsoft 365 connector, the tool must be saved on each. Users can then choose Always allow, and a user's earlier Always allow choice can take effect right away, so Claude can stop asking that user. Organizations that have enabled HIPAA are the exception: the limit stays.